More than 12.5 million household visits a year, or an average of 35,000 families daily nationwide, pass through one piece of food bank software, by the figures in Anthropic's case study of Mid-Ohio Food Collective. For people sent by a physician, enrollment in the Mid-Ohio Farmacy program is complete in every case before they come through the door. The software is FreshTrak, which the Food Collective's team builds with Claude.